**Codebase overview with Claude Code**

The codebase overview recipe in Claude Code gives a quick picture of an unfamiliar project's structure. Move to the project root, replacing `/path/to/project` with your own path, and start Claude Code:

```bash
cd /path/to/project
claude
```

Begin with a high-level request:

```text
give me an overview of this codebase
```

After that, dig into specific components with follow-up prompts such as "explain the main architecture patterns used here", "what are the key data models?" and "how is authentication handled?".